A gate like `approved(input.To)`, called inside a handler under the Claude API Go SDK's beta tool runner (`BetaToolRunner`), may be invoked in parallel. The gate is an application function that decides whether the tool's work may proceed. The runner executes the handlers for one turn concurrently, so several of them can be asking for approval at once, and the function must be written to be safe under parallel calls.

```go
if !approved(input.To) {
    return anthropic.BetaToolResultBlockParamContentUnion{}, fmt.Errorf("denied by the user: %s", input.To)
}
```